**My IDE can't work out which `Model` class to import, and I'm unsure how the pieces of a Claude message request chain together in Java. What are the packages?**

In the Anthropic Java SDK, both classes that you need live in the `com.anthropic.models.messages` package: `MessageCreateParams` is the request and `Model` holds the model constants.

```java
import com.anthropic.models.messages.MessageCreateParams;
import com.anthropic.models.messages.Model;

MessageCreateParams params = MessageCreateParams.builder()
    .maxTokens(1024L)
    .addUserMessage("Hello, Claude")
    .model(Model.CLAUDE_OPUS_5_6)
    .build();
```

The chain starts with `MessageCreateParams.builder()`. `maxTokens(1024L)` sets the token limit, `addUserMessage(...)` adds your text as a user message, and `model(...)` selects the model. Calling `build()` produces the finished request object, which you then pass to `client.messages().create(...)` to get a `Message` back.